**What should my runbook say to do on a 401 during EFS storage setup?**

*I'm writing instructions for a teammate who'll finish the bucket work after me.*

Tell them to get a new access token. Admin API requests for Enterprise Frontier Safeguards (EFS, in beta) customer-owned storage authenticate with a token that has the `org:admin` scope, and that token is short-lived. A 401 error is the signal to replace it. The new token needs the same scope, and its account must have the admin role. With cURL it goes in the `authorization: Bearer` header. With the `ant` CLI or an Anthropic SDK, put it in `ANTHROPIC_AUTH_TOKEN` and leave `ANTHROPIC_API_KEY` unset, because the API key gets sent when both are set.